Lukas, a platform engineer, wrote a careful list of the tools an AI agent may use in his company's repositories. He wants to be sure that nothing beyond that list can ever run.

In Claude Code Action, the default does not guarantee that. Its documentation lists operations under "What Claude Cannot Do" and says the action gives Claude no tools for them. However, in auto mode, which is the default, a tool call outside the user's allow rules can still run if the safety review passes it. Allow rules are the entries that permit particular tool calls. For a strict list, the documentation directs users to this setting:

```
--permission-mode acceptEdits
```

Lukas should use that option if his allow rules must be the full boundary, since auto mode adds the safety review as a second way for a call to be permitted.